Two weeks before the holiday rush, a bakery's developer considers moving the custom-cake ordering bot to Claude Sonnet 5.6. She has started a manual search through the repository for anything tied to the old model, and she doesn't want a single file changed until the owner agrees.

Claude can do that survey. This `/claude-api` command asks for a list of what would break and tells Claude to leave the code alone:

```text
/claude-api list what breaks moving to claude-sonnet-5-6. Don’t edit code.
```

She can show the resulting list to the owner. Once the move is approved, a second command has Claude perform the migration of the existing project:

```text
/claude-api migrate this project to claude-sonnet-5-6
```

Both commands name the target by its Claude API model ID, `claude-sonnet-5-6`. The first one checks, and the second one migrates.